**Evidence before shipping a rewritten review prompt**

A revised prompt may produce longer reviews from Claude Sonnet 5, but length alone does not show that more real bugs are being caught. Measurement settles the matter. Take a portion of the existing evals or test cases, run each prompt version against it, and adjust the wording in rounds. An improvement is confirmed when recall (real bugs reported) or F1 score (precision and recall combined) rises.